**My computer use loop grabs the first tool call in Claude's response, runs it and replies. It works for a while, then dies with `invalid_request_error`. Why?**

Your loop is probably leaving calls unanswered. With `computer_toolset_20260801`, Claude often returns several `tool_use` blocks in one response, known as a batch action. The Claude API rejects a follow-up request with `invalid_request_error` if any block in that batch lacks a `tool_result`.

That explains the pattern: turns with a single call are fully answered, but the first multi-call turn makes your next API request fail. Iterate over all `tool_use` blocks in order and return a result for each. If you stop early because an action failed, the unexecuted blocks still need results, marked `is_error: true` with the text `Not executed: an earlier computer action in this turn failed.`